**Q: Some Claude Code mod test stubs I've seen return `{ value: ... }` and others return `{ result: 'ok' }`. I thought everything had to be wrapped in `value`. Which is correct?**

Both are, depending on what the stub answers. A stub is a hook, registered with `on`, that answers in Claude Code's place.

For a mods API call, return an object with a `value` field holding what the call resolves to in your mod. For one of Claude Code's events, such as `turn.step` or `tool.call`, return that event's own result with no wrapper:

```typescript
on('store.get', () => ({ value: 7 }))      // $.store.get resolves to 7
on('tool.call', () => ({ result: 'ok' }))  // the event's own result
```

Watch for two special cases: stubs for `$.session.send` and `$.prompt.fill` also return their event's result.